Intuit QuickBooks in Claude, a plugin available in the United States on web and desktop, helps a user catch up on their books. It can categorize a backlog of transactions, match them to invoices and bills, and reconcile accounts against bank statements. The user can also set a rule for how to categorize a vendor, such as "My web hosting bill is always software." Approving a rule that adds transactions automatically means future matches are added without asking.